Sofia's GitHub branch rule requires one approval, which she meant to be a teammate's. She finds a merged pull request whose only approval came from Claude.

Claude Approvals, in public beta for Team and Enterprise plans as part of Claude Ship, can post an approving review when its policy allows, and GitHub can count that review as the one required approval.

To stop Approvals from posting it, Sofia adds a `claude: comments` rule, meaning Claude doesn't approve, to the repository's root policy file. The rule must be unconditional, written for every path (`paths: ["**"]`), and have `nested: inherit` set on it. The root policy file also has to be enforced rather than in observe mode, where the check only shows what it would decide. One exception remains: a parent policy file can bypass the rule with `nested: bypass`.